**Our team always releases by cutting a Git tag. I tagged the plugin repo, so is it live for members in chat and Cowork?**

No, not from the tag alone. Organization sync, which delivers a Team or Enterprise organization's plugins to members' claude.ai accounts, doesn't read Git tags, so creating one releases nothing. What it reads is the repository's default branch. Get the new version onto that branch and then have the marketplace (the repository you added in organization settings) sync. That happens on the push if **Sync automatically** is on, or when an Owner selects **Re-sync**. A tagged commit that exists only outside the default branch won't reach members through this route.